**I run agents on an open-source framework myself. Why did etoro move its internal agents away from that approach?**

etoro started there too. Its first fleet of internal agents ran on an open-source framework, and Anthropic's case study says that experience showed the team where the hard work sits. As the team put it, "Being early taught us the hard truth: the demo is easy, the loop is everything." Instead of maintaining that loop itself, etoro put Claude Code at the center of every agent. CEO Yoni Assia noted, "The engine is Anthropic's full-time job, and it improves every week." The change left etoro's engineers to build what only they could: how agents route work, delegate to each other, judge their own output, and stay safe.